**Handing work to a fresh Claude conversation**

One conversation has finished planning a refactor, and the application wants a second conversation, with different earlier messages, to carry it out. Pasting the first one's thinking blocks into the second won't transfer the reasoning. On Claude models with preserved thinking, such as Claude Haiku 5.5, thinking cannot travel to a conversation that has a different history. What the Claude API developer should use to open the second conversation is a summary of the first.